**Why Claude Code did not run a command written mid-sentence**

A message such as "please run /compact now" does not trigger anything as a command in Claude Code, because the slash name is not the first thing in the message. Recognition happens in one position only, the very beginning. Put the command name first, then add any extra input after it; Claude Code hands that trailing text to the command as arguments. For example, in `/code-review ultra`, the word `ultra` is the argument given to `/code-review`.